A list of clinical trial sites ordered by predicted enrollment rate can shape a site selection strategy, whether the team is studying a disease area or preparing one planned study. Claude obtains such a list from Site Ranking, a service of the Medidata connector, after the user supplies inputs like the planned phase and indication. The predicted sites then serve as a starting point for deeper analysis with Claude. Only Intelligent Trials/Study Feasibility subscribers can use it, with queries that match their subscription access.